A product manager at a small battery company wants to know what has already been patented worldwide around a new cell design. She also wants to see how related US applications fared while they were under examination. She works in Claude and would like to do this research there.

IP Author is a plugin listed in the Claude marketplace under the description "Patent search and analysis." It lets users search and analyze IP Author's global patent corpus of 183 million publications, along with US prosecution data, meaning the record of how applications were examined. The global corpus answers her first question, and the US prosecution data answers her second. To start, she opens the IP Author listing in the Claude marketplace and selects "Add to Claude." The listing says that results are research support, not legal opinions, and should be reviewed by qualified counsel.